To configure the Team Chat side of an LLM-powered Zoom chatbot, the Zoom plugin's Team Chat bot use case (in anthropics/knowledge-work-plugins on GitHub) sets aside five environment variables, grouped separately from the LLM key and the server port. The group covers a client ID, a client secret, a bot JID, a verification token and an account ID. Borrowed from the plugin's zoom-team-chat skill, their names are:

```bash
ZOOM_CLIENT_ID=
ZOOM_CLIENT_SECRET=
ZOOM_BOT_JID=
ZOOM_VERIFICATION_TOKEN=
ZOOM_ACCOUNT_ID=
```